A domain hosting agent asks, "May I delete the old DNS records?" and ends its turn while a propagation check is still in progress. The developer's permission code unlocks deletion as soon as the next message with the `user` role appears in the history.

That rule breaks with async tools on the Claude Messages API. The check was answered with `"status": "running"`, and its outcome goes back later as a `tool_result` block inside a `user` message that the application writes:

```json
{
  "role": "user",
  "content": [
    {"type": "tool_result", "tool_use_id": "toolu_01", "content": "Job 4: propagation complete."}
  ]
}
```

The message follows Claude's `end_turn` and has the `user` role, yet it contains tool output and no decision from a person. The application must not count it as approval of the risky call. Late results are also handled as untrusted, like any other tool output.